**Why isn't Managed Agents zero-retention?**

*Just curious while reading up on Claude Managed Agents: it's marked not eligible for ZDR. Is that absolute, and what actually sticks around?*

Zero Data Retention (ZDR) doesn't currently cover Managed Agents, with one exception: self-hosted Managed Agents under Legacy ZDR. The beta is also not currently eligible for HIPAA Business Associate Agreement (BAA) coverage.

As for what persists, sessions are stateful resources, and a session's transcript stays until you delete it. Archiving doesn't remove that history. If you run a self-hosted sandbox, there are also copies of tool inputs and outputs on your own infrastructure, and retaining or deleting those copies is up to you.